Using 1,750 container hours in a month leaves an organization 200 hours past its 1,550 free hours, which costs $10 at $0.05 USD per hour, per container. Some of that time may come from the 5-minute minimum, or from requests whose files were preloaded onto a container although the tool was not called. This time-based charge, separate from tokens, belongs to the Claude API code execution tool and applies when a request lacks `web_search_20260209`, `web_fetch_20260209` or later versions of them.